**Who answers for legal compliance when nonprofit data goes into Claude**

Responsibility for following the laws that govern donor, client or health data stays with the nonprofit after that data enters its Claude Team or Enterprise account. What Anthropic provides by default is no training on that content and narrow visibility. Staff see it only when it's shared with them, and Owners and Admins can't browse conversations in the app, although limited routes such as the Primary Owner's export of all conversations do reach content. The documents to consult on this are Anthropic's Commercial Terms and its Data Processing Addendum.